**I'm new to this. I have a cost report by project and a project usage response. Which fields join them so finance sees names?**

Join on the project ID, which has a different field name on each side. In a Usage and Cost Analytics API cost report grouped by project, every row carries `claude_project_id` inside its `group` object. Find the same value as `project_id` in the response from the Claude Enterprise Analytics API endpoint Get Chat Project Usage (for `claude_proj_` IDs) or Get Project Usage (for `chan_` IDs), then read `project_name` from that match.

Have your code tolerate a missing name, because either endpoint can leave a project without one. Showing the ID in that case keeps the row identifiable. Grouping by project is in beta and limited to Claude Enterprise organizations with access to project tags.